`installation_preference` is the only body field of `POST /v1/organizations/plugins/{plugin_id}/installation_settings/{target}` in the Claude Enterprise Plugins API, and it must be present. It takes `required`, `auto_install`, `available` or `not_available`. The Java and PHP SDKs spell it `installationPreference`; the C# and Go SDKs spell it `InstallationPreference`. The request creates the target's setting on an organization-owned plugin or changes the value already held, then returns the setting. Sending the value that the target already holds changes nothing. The scope needed is `write:plugins`.

```json
{ "installation_preference": "auto_install" }
```